**Claude Tag adapts to how a channel treats its replies**

Claude Tag uses channel memory to record how its unprompted replies, the ones it posts without being @-mentioned, are received. It notes whether people in the channel act on those replies or ignore them. In a channel that ignores them, Claude replies less on its own. Including `@Claude` in a channel message remains the way to guarantee a reply.